`org_user_invite_sent`, `org_user_invite_re_sent`, `org_user_invite_accepted`, `org_user_invite_rejected` and `org_user_invite_deleted` are five activity types in the Claude Compliance API's activity feed, which is read with GET `/v1/compliance/activities`. Together they cover the life of an organization user invite. The first marks an invite going out, the second marks it going out again, and the last three mark its acceptance, rejection or deletion. Each one arrives in the response's `data` array as its own object, such as `OrgUserInviteSent` or `OrgUserInviteDeleted`, with a `type` and an `actor`.